**Encryption keys**, on the Data and privacy page under **Organization settings** in claude.ai, is where a Claude Enterprise organization adds its customer-managed encryption key (CMEK). Click **Add key**, enter a **Display name** and select **AWS KMS**. Select the checkbox confirming that you have read the CMEK documentation, then click **Continue**. Finally, paste the key's ARN into **KMS key ARN** and click **Add**.